**Q: Which request headers does the Claude API's skill deletion call accept, apart from my credentials?**

Three headers are defined for Delete Skill (`DELETE /v1/skills/{skill_id}`, a beta endpoint of the Claude API), and all three are optional:

- `anthropic-version` takes a string. Anthropic's curl examples for this endpoint send `2026-10-21`.
- `anthropic-beta` takes an array of `AnthropicBeta` values.
- `anthropic-workspace-id` takes a string. The example request for Claude Platform on AWS includes it.

Authentication is handled separately and depends on the platform. A request to `api.anthropic.com`, for instance, carries `Authorization: Bearer $ANTHROPIC_API_KEY` alongside any of these optional headers.